Developers who wanted a smaller Claude model to run an agent task while getting advice from Opus gained a built-in way to do so on April 9, 2026. On that date Anthropic released a beta feature on the Claude Platform meant to reduce this arrangement, known as the "advisor strategy", to a one-line change in an API call. The feature is called the advisor tool.